**A self-paced loop that stopped without being cancelled**

In Claude Code, a `/loop` started without an interval relies on Claude to schedule each following iteration. If an iteration finishes and Claude hasn't scheduled another, the loop can stop even though you never pressed a key. When you want one more iteration roughly 20 minutes after that point, the name to look up is `CLAUDE_CODE_LOOP_KEEPALIVE`.